**I heard that under the Claude for Financial Advisors CLA even a post in an issue tracker counts as "submitted" unless I label it otherwise. True?**

That is right for trackers managed by or on behalf of Anthropic. The Individual Contributor License Agreement (CLA) v2.2 for Claude for Financial Advisors defines "submitted" as any form of electronic, verbal, or written communication sent to Anthropic or its representatives. Its examples, which are not exhaustive, are electronic mailing lists, source code control systems, and issue tracking systems managed by or for Anthropic for discussing and improving its products (the "Work"). Communication is excluded when you conspicuously mark it, or otherwise designate it in writing, as "Not a Contribution."